Changes to Zoom users are covered by five webhook events in the webhooks reference of the partner-built Zoom plugin for Claude (GitHub repository anthropics/knowledge-work-plugins). A new user triggers `user.created`, a change to one triggers `user.updated`, and removal triggers `user.deleted`. Activation and deactivation have names of their own, `user.activated` and `user.deactivated`.